**We rolled out AI tools and our leadership keeps asking whether it's working. I figured seat counts and login numbers would answer that. Does Anthropic's AI Fluency webinar take the same view?**

No, it starts from the opposite premise. Anthropic's webinar "Measuring AI Fluency at Your Organization," scheduled for October 13, 2026, was pitched at exactly your situation: AI has been rolled out and leadership wants to know if it is working. Its description says that "seat counts and logins don't tell you whether your people are actually getting good at it." One of the listed topics was what AI Fluency is and why usage numbers alone don't capture it.